**`usage_limit` in Claude Code's `system/api_retry` event**

`usage_limit` is an optional object on the `system/api_retry` event that Claude Code writes to `stream-json` output before a retry. It is present only while the retry waits for a usage limit to reset and `CLAUDE_CODE_RETRY_WATCHDOG` is set. Its `resets_at` field is the reset time in Unix seconds. An optional `rate_limit_type` field names the limit, for example `seven_day`. The object requires Claude Code v2.1.348 or later.